**Cloudflare Tunnel and localtunnel for Zoom webhooks**

Cloudflare Tunnel and localtunnel are the two alternatives to ngrok that the Zoom plugin's testing guide, in Anthropic's knowledge-work-plugins repository, lists for exposing a local webhook server. Cloudflare Tunnel runs through the `cloudflared` command, installed with brew and pointed at the local server's base URL. localtunnel installs from npm and runs as `lt` with a port number.

```bash
# Cloudflare Tunnel
brew install cloudflare/cloudflare/cloudflared
LOCAL_WEBHOOK_BASE_URL="http://YOUR_DEV_HOST:3000"
cloudflared tunnel --url "$LOCAL_WEBHOOK_BASE_URL"

# localtunnel
npm install -g localtunnel
lt --port 3000
```